Rafael looks after developer tooling at a game studio. His switch that limits Claude Code to approved tool servers sits in the settings file, yet a registry policy outranks that file and carries its own list of servers. He can't tell whether the switch counts, or which list wins.

The switch is `allowManagedMcpServersOnly`, Claude Code's MCP server lock. On Claude Code v2.1.273 or later, it also applies from an admin source below the winning managed source, so the copy in his managed settings file takes effect. While the lock is on, the managed `allowedMcpServers` list comes from the highest-priority admin source that sets one. In Rafael's case that is the HKLM registry policy, which outranks the file.

A list entry looks like this:

```json
"allowedMcpServers": [{ "serverUrl": "https://mcp.internal.example.com/*" }]
```

Rafael edits the list in the registry policy and confirms that machines run v2.1.273 or later.